**I saw something called Patchstack in the Claude marketplace. What does it actually do?**

Patchstack is a plugin listed in the Claude marketplace at claude.com/marketplace/plugins/patchstack, and its job is to connect a JS/Node project to Patchstack. According to the listing, that connection has three parts. The plugin checks the project's packages for known vulnerabilities, it adds runtime protection, and it gives you one link to connect your Patchstack account. The listing names JS/Node projects as the kind of project that it is for, so the packages being checked are the ones in a JavaScript or Node codebase. The page has an "Add to Claude" button for adding the plugin.